**Troubleshooting: Claude brought up an app I didn't mention**

*Symptom.* You asked Claude for help putting together a dinner, and it started building an Instacart cart. Or you asked about a weekend hike, and it pulled up nearby trails from AllTrails. In neither case did you name the app.

*Cause.* This is expected behavior for connected apps, the outside services you have linked to Claude. After you connect one, whether it is Instacart, AllTrails or Spotify, Claude can raise it unprompted when it fits what you're doing, which spares you from requesting it by name each time. Claude follows the subject of the conversation and suggests an app in the thread when the app matches that subject.

*Is the suggestion an advertisement?* No. Claude doesn't accept payment for recommending any connected app, and it carries no advertising, paid placements or sponsored rankings. The reason Instacart surfaced in a dinner conversation is that it matched your request.

*Fix for the current conversation.* If you would rather plan the dinner without Instacart, turn the app off for this chat. Click the "+" in the lower left of the chat, hover over Connectors, and switch the app's toggle off. Claude won't use that app for the conversation. The toggle covers that one conversation only, so it is a narrower step than disconnecting the app from Claude.